**Overriding the model: which one counts for async tools?**

*My Claude Managed Agents agent is saved with one model, and I override it when starting sessions. With async tools enabled, does the API validate the saved model or the override?*

It validates the agent's model as it stands after any overrides, so the override is the one that needs to support async tools.

The check doesn't end there. The API also looks at the model of each predefined agent that your agent lists, including one the session never starts. A listed agent on an unsupported model can make the create fail with a 400 and `error.details.error_code: "async_tools_unsupported"`, even when your overridden model is fine. The advisor's model isn't checked. If you get that error, create the session again without `async_tools` and tell the user.